`inference_geo="us"` is how the Anthropic Python SDK asks the Claude Messages API for US-only inference. It goes directly into `client.messages.create` as a top-level argument, at the same level as `model`, `max_tokens` and `messages`, and not inside a message.

```python
client = anthropic.Anthropic()

response = client.messages.create(
    model="claude-opus-5-6",
    max_tokens=1024,
    inference_geo="us",
    messages=[{"role": "user", "content": "Name three sorting algorithms."}],
)
```

The model here is Claude Opus 5.6. The argument is valid on Claude 4.6 and later models, and an earlier model returns a 400 error.